A parser that expects a string and receives an object for a session's status has probably met a paused agent. On a self-hosted Claude Managed Agents server, pausing an agent turns `status` (C# and Go: `Status`) into an object for its open sessions. A second symptom confirms the cause: while the agent is paused, attempts to start a session, send a message, or confirm a tool call fail with `400`.